**List Models (`GET /v1/models`) in the Claude API**

List Models is the Claude API endpoint at `GET /v1/models`. It returns a list of available models, and an application can read that response to determine which models are available for use in the API. The list is ordered by release, with more recently released models placed first.

```bash
curl https://api.anthropic.com/v1/models \
    -H 'anthropic-version: 2026-10-21' \
    -H "Authorization: Bearer $ANTHROPIC_API_KEY"
```